**What an MCP client does when a polled task is waiting for input**

Suppose a client polls a task with `tasks/get` and the status comes back as `input_required`. Retrieving the server's input requests is mandatory (MUST), and the call for that is `tasks/result`. Answering is recommended (SHOULD): the client builds a result for each request, for instance by prompting the user, and submits the answers through `tasks/input_response`. This client behavior is defined for the persistent (Tasks) workflow in Multi Round-Trip Requests, Model Context Protocol SEP-2322, created 2026-02-03 and preserved in Final status without later protocol changes.

The mandatory call:

```json
{
  "jsonrpc": "2.0",
  "id": 3,
  "method": "tasks/result",
  "params": {
    "taskId": "echo_dc792e24-01b5-4c0a-abcb-0559848ca3c5"
  }
}
```